**I just moved into quality engineering and a part failed inspection. How would Claude for Manufacturing help me with something like that?**

Anthropic's Claude for Manufacturing plugin covers that process in four steps. You can have Claude document the failure, check past reports for the same problem, rank the likely causes and draft the corrective action report. Verifying the fix for that report is still your job.

The supporting material can come through the plugin's Microsoft 365 connector. With it, Claude finds procedures, supplier emails and exported reports in shared folders and inboxes, so you can bring them together into one job.